An engineering director at a retailer asked developers to paste a list of approved models into their own Claude Code configuration. Some did, some didn't, and he wants a rule that holds across the company.

The list is the `availableModels` key, an array of model aliases or IDs. It is valid in any settings file (user, project, local or managed), but the way to enforce it for an organization is to deploy it in managed settings:

```json
{
  "availableModels": ["sonnet", "haiku"]
}
```

From there Claude Code applies the list to the `/model` command, the `--model` flag, and the `model` key in a developer's own files. Under the default prefix matching, the Default option can still land on an unlisted model, so the director also needs `enforceAvailableModels` to restrict it.